**Adding and removing tools: where the Anthropic PHP SDK gained support**

Blocks for the addition and removal of tools first appeared in Anthropic's PHP library on 2026-07-24. That release, Anthropic PHP SDK 0.40.0, also introduced an event type called `tool_change`. The beta for tool changes in the middle of a conversation was added separately on 2026-08-06, when version 0.41.0 included `mid-conversation-tool-changes-2026-07-01`.